An on-call engineer gets paged at night and ignores the AI assistant's diagnosis, because past diagnoses sounded certain and were shallow. His manager wants to know what would make such help worth reading.

Cognition, the company behind the AI software engineer Devin, had this problem in incident triage, the work of sorting out what went wrong. Models before Claude Fable 5 tended to stay at the surface of the logs instead of digging for the relevant line. In the words of Silas Alberti, Cognition's SVP of Research, they would "confidently claim the first plausible thing they discover and then stop." Engineers learned to tune them out.

In Cognition's experience, Claude Fable 5 pinned down the root cause and said what it didn't know. Alberti says that this is what actually rebuilds trust.